Imagine two companies that both load the full text of the same novel into their Claude prompts, with matching instructions word for word. Neither company's requests can read the cached prefix that the other wrote, so each organization has to create its own cache entry. In Claude's prompt caching this guarantee is called organization isolation, and it means that caches stay separate even for identical prompts.